Support for structured outputs covers four Claude Sonnet models and two Claude Haiku models. Structured outputs is the Claude Platform feature in which the developer sends a JSON schema with the request and Claude's response follows it.

- Sonnet: `claude-sonnet-5-6`, `claude-sonnet-5-5`, `claude-sonnet-5`, `claude-sonnet-4-6`
- Haiku: `claude-haiku-5-5`, `claude-haiku-4-5-20251001`

One of the two Haiku IDs, `claude-haiku-4-5-20251001`, includes a date suffix.